**Is it one repository per session in Claude Managed Agents? I was about to spin up three sessions for three GitHub repos.**

One session can hold all three. In Claude Managed Agents (beta, header `managed-agents-2026-04-01`), a session has a `resources` array, named `Resources` in the C# and Go SDKs, which lists what gets mounted into the session sandbox. Add one entry of type `github_repository` for each repository, so three repositories means three entries.

Each entry needs a `url` in the form `https://github.com/<owner>/<repo>`, without a `.git` suffix. If you leave out `mount_path`, a repository is cloned to `/workspace/<repo-name>`. Settle the full list before you create the session, because repositories stay attached for the session's lifetime and a different set requires a new session.